Seven years of review files seems excessive to the lead of a small home-repair quoting app, who wants to cut the period to one week.

The setting is `ReviewExpiryDays` in the Amazon S3 CloudFormation template for Enterprise Frontier Safeguards (EFS) on Claude Platform. It defaults to 2555 days, about 7 years, and accepts 1 to 9999. Every object whose name starts with `review-` expires under it: cases, summaries, notices and the team's own responses, counted from when each is written or replaced. A summary expires after `TranscriptsExpiryDays` if that is shorter. To set it, add `ReviewExpiryDays=<days>` to `--parameter-overrides`.

One week is too short. A file expires even if its review is incomplete, so the number should be at least 8 days longer than the time to respond to a case, which Anthropic can supply. A new number also covers files already stored, so lowering it can expire older files and remove earlier versions.